**`output_tokens_details.thinking_tokens` (Claude API, Python SDK)**

`response.usage.output_tokens_details.thinking_tokens` is the number of tokens that a Claude API response spent on thinking. The neighboring field `response.usage.output_tokens` gives the response's total output. Python code confirms that the details object is present before reading from it, using an assignment expression. In this snippet, `output` and `thinking` are counters that start at 0:

```python
output += response.usage.output_tokens
if details := response.usage.output_tokens_details:
    thinking += details.thinking_tokens
```